Logging what happened at each step of a tool loop is possible from the response body itself. Token counts are under `usage` as `input_tokens` and `output_tokens`, the reason Claude stopped is in `stop_reason`, the model name is in `model`, and the blocks are in `content`. A message `id` and `role: "assistant"` are present too. These fields appear in the Claude Messages API response that calls the tool and in the one that answers, shown here.

```json
{
  "id": "msg_018gCsTGsXkYJVqYPxTgDHBU",
  "role": "assistant",
  "content": [{ "type": "text", "text": "Bring a windbreaker, sunglasses, and water." }],
  "model": "claude-opus-5-6",
  "stop_reason": "end_turn",
  "usage": { "input_tokens": 720, "output_tokens": 41 }
}
```